A paralegal reviewing a lease portfolio needs to sort by start date, but extracted dates written in mixed styles would not sort cleanly, and an absurd term length could slip through unnoticed. The corporate-legal plugin's `/tabular-review` skill (GitHub repository anthropics/claude-for-legal) addresses both problems in Step 4, its normalization pass over the completed table. For every column typed `date`, `duration` or `currency`, the skill instructs Claude to check format consistency and normalize the values. It also instructs Claude to flag implausible values, and its own examples are a 99-year term and a $1 cap. A flagged cell gets the state `needs_review`, which means that something was found and a person has to make the call.